`ant beta:sessions connect` is a command of the `ant` CLI for sessions in Claude Managed Agents (beta). It offers two ways to look at a session. It can open the session viewer, the same one that the Claude Console provides for inspecting what an agent did, or it can follow the session in your terminal.

```
ant beta:sessions connect
```